Claude Code 2.1.287 or later, where mods load by default, is what one context-window forecast mod requires, even though it was built and tested on the earlier 2.1.280 and passes `claude plugin validate` on 2.1.285. Running it also calls for a terminal, since the `AbovePrompt` band is rendered only on the terminal surface. Nothing has to be configured and no environment variables have to be set. These are the requirements of Token Weather in anthropics/claude-code-playground.